**Newbie question: I want Claude to check stock levels in our warehouse system. Who actually runs that check, Claude or my app?**

Your app does. On Claude Platform the feature for this is custom tools, meaning tools that you define yourself. The work is split in three steps. Claude asks to call the tool, your own code runs it, and your code returns the result to Claude.

For the warehouse case, a shopper asks whether an item is available, and Claude requests your stock-check tool. Your program then queries the warehouse system and sends the count back, so that Claude can use it in its answer. Claude makes the request, while the execution stays in the code that you wrote.